`client.organization.users.list()` is the Python SDK method of the Claude Admin API that lists the members of an organization. The result is iterable, and every user it yields has an `id`, an `email`, and a `role`. The `limit` argument, set to 10 below, controls the page size, and further pages are fetched as the loop proceeds.

```python
client = anthropic.Anthropic()

users = client.organization.users.list(limit=10)

for user in users:
    print(f"{user.id}: {user.email} ({user.role})")
```